# Review questions on access in the Claude apps gateway AWS Terraform module

The module at `examples/gateway/aws/terraform` in `anthropics/claude-code` deploys the Claude apps gateway on ECS Fargate. These answers cover what the deployment can touch and how its data is handled.

**What do the IAM roles permit?**
There are two, both least-privilege. Bedrock invoke on the Anthropic model ARNs goes to the task role. The execution role has the AWS-managed ECS execution policy plus `secretsmanager:GetSecretValue`, limited by ARN to exactly the three secrets that the module creates.

**Do the policies affect other resources in the account?**
They do not. The inline policies are scoped to those roles, and nothing else in the account is touched.

**How do the tasks reach AWS services and the identity provider?**
They sit in private subnets without a public IP. Bedrock, the identity provider (IdP), Secrets Manager, ECR and CloudWatch Logs are all reached through the NAT gateway.

**Is the database connection encrypted and verified?**
The connection to the store, an RDS for PostgreSQL instance, uses `sslmode=verify-full` against the RDS CA bundle baked into the image. On the server, `rds.force_ssl=1` enforces TLS.

**Where should Terraform state live?**
State holds secrets and must never be committed. For teams, the README recommends a `backend.tf` containing a `backend "s3"` block with a bucket, a region and a key such as `claude-gateway/ecs`, which makes state shared, locked and out of git. Setting `use_lockfile = true` gives S3-native locking on Terraform 1.10 or later, and `dynamodb_table` is the alternative.